**Documentation that loads only when needed**

Database schemas, API documentation, domain knowledge, company policies and detailed workflow guides can all inform Claude's work without crowding a skill's SKILL.md file. Stored separately, they enter the context only when Claude determines that it needs them. When one of these files is large, meaning over 10k words, SKILL.md should carry grep search patterns for it. The skill-creator guide in Anthropic's financial-services repository assigns this material to the `references/` folder, where `references/policies.md` might hold company policies and `references/mnda.md` a company NDA template.